A startup CTO is rebuilding her monolith with a new architecture in a new language. She plans to test her instructions by comparing one translation that follows them with one that has never seen them.

That comparison is the bakeoff from Step 2 of the Claude Code Migration Kit, and the kit declares it invalid for redesign migrations. When the architecture changes, a diff between rule-following and native translations measures the redesign, not the rules.

The kit substitutes two practices. One is adversarial review of the design doc itself, the document that the rulebook becomes in a redesign. The other is disposable full runs: she runs the whole migration cheaply, reviews what came out, fixes the rules and throws the run away.